**Choosing a scope for a Claude apps gateway spend limit**

Because a Claude apps gateway sends inference through a single shared upstream credential by default, the provider's bill does not separate developers (on Amazon Bedrock, per-developer AWS cost attribution changes that). Spend limits on the gateway put ceilings on individuals, and `scope.type` decides whom a cap covers.

**One developer needs a different ceiling.** Use `user`, and pass the person's OpenID Connect (OIDC) `sub` as `scope.user_id`. The `sub` is the stable user ID that the identity provider (IdP) assigns.

**Everyone on a team should have the same individual ceiling.** Use `rbac_group`, and pass the IdP group's name as `scope.rbac_group_id`.

**Every developer needs a baseline.** Use `organization`, the org-wide default.

**A team should share one monthly budget.** None of the caps above does this. Group and organization caps are per-seat defaults, which means each member inherits the full amount separately. Set a pooled budget instead, and check that every gateway replica runs v2.1.316 or later.

The gateway accepts all three scope types. Anthropic's public `POST` is user-only today, so do not assume the two behave alike.

When several scopes cover the same person, the gateway works out the effective cap for each period separately. A per-user override comes first. Without one, the person's group caps apply, and the most restrictive wins unless `admin.group_limit_mode: max` is set, in which case the least restrictive wins. With no group cap, the org default applies, and with no org default the period is unlimited.